**A holiday weekend and a retry window**

Priya runs the backend for a farm-equipment rental app whose Claude-powered booking assistant keeps its safety data in the company's own cloud bucket. On Saturday morning she finds that writes began failing on Friday night, and she wonders whether the repair can wait until Tuesday.

It can't. With customer-owned storage in Enterprise Frontier Safeguards (EFS, in beta), Anthropic retries a write that fails, but the bucket has to be working again within about 46 hours of the request, and each workspace has to stay on that bucket. Otherwise that request's data can be lost. The clock runs per request, so Friday night's traffic reaches its limit on Sunday evening. Priya should restore the bucket now, leave the workspace's storage setting unchanged, and tell her Anthropic account team as soon as she can.